A plugin marketplace hosted on Bitbucket Data Center, or one that sits behind GitLab deploy tokens, could authenticate on third-party (3P) Claude Desktop deployments starting on 2026-08-25. What made this work was new support for marketplace credential helpers whose output includes a username or `authtype=Bearer`. That support was added in Claude Desktop v1.37937.0.